**Pairing session: bringing up a stubborn MCP tunnel**

Priya and Tom were debugging an MCP tunnel on Claude Platform (research preview) that would not connect.

**Tom:** I opened the cloudflared logs, since cloudflared makes the outbound connection to the tunnel edge. There's a warning about the UDP receive buffer size. Is that our failure?

**Priya:** Right logs, wrong line. That warning is a QUIC tuning hint, and it isn't an error. What did you set for `TUNNEL_TOKEN`?

**Tom:** I pasted it from my notes this morning.

**Priya:** Compare it with the original. A token that is absent, expired or copied wrongly is a common cause of a tunnel that won't connect.

**Tom:** The last few characters are cut off. With the full value the tunnel connects, but requests still fail, and now the proxy log says `tls handshake failed`.

**Priya:** Then we've moved to the second layer, inner TLS, which runs from Anthropic to our proxy. The proxy writes that message when Anthropic rejects its certificate. Is the server certificate past its expiry date?

**Tom:** It's valid. I issued it last week from the CA we registered for the staging tunnel.

**Priya:** This is a different tunnel, though. The signing CA must be registered with Anthropic for the tunnel that is using it. Check whether this one has that CA registered.

**Tom:** It has an older CA and not this one. I'll register the CA that signed the certificate.

**Priya:** While you're there, confirm the Subject Alternative Name too. That is the third item to verify for this message.